**Q: How does the ticket-triage skill tell a bug from a feature request from a how-to?**

The ticket-triage skill in Anthropic's customer-support plugin gives Claude three sample customer phrasings, each tied to a category:

- "It used to work and now it doesn't" is a **Bug**.
- "I want it to work differently" is a **Feature request**.
- "How do I make it work?" is a **How-to**.

A customer describing lost behavior has a bug, one asking for different behavior has a feature request, and one asking for guidance has a how-to question. For tickets that stay ambiguous, the skill tells Claude to lean toward Bug, on the reasoning that it is better to investigate an issue than to dismiss it.